Users of a screenwriting assistant occasionally see a reply bubble with no usable scene in it. That puzzles the developer, who had configured a second model to rescue anything `claude-fable-5-2` declines.

The Claude API's beta `fallbacks` parameter re-runs a declined request on a fallback model, but that model can refuse too. If the final response has `stop_reason: "refusal"`, the whole chain refused and nothing rescued the request. The Python code needs a branch for this outcome:

```python
response = client.beta.messages.create(
    model="claude-fable-5-2",
    max_tokens=16000,
    betas=["server-side-fallback-2026-07-01"],
    fallbacks=[{"model": "claude-opus-4-8"}],
    messages=[{"role": "user", "content": scene_request}],
)

if response.stop_reason == "refusal" and response.stop_details:
    print(response.stop_details.category)
    print(response.stop_details.explanation)
```

On a refusal, `stop_details` holds structured information about it. The app can use that branch to tell the writer that the request was declined.